Making it obvious to Claude what is actually needed is the aim of all context structuring. Fluent prompt writers pursue it by considering where information sits in the context window, deciding what to keep and what to cut, and preventing critical instructions from drifting into the dead zone in the middle, where they are easily missed. These more sophisticated methods build on a simpler first step, the practice of placing key instructions at the beginning and end of the context, which is only where the skill starts.